**Q: Task budgets or session budgets? I see both names and can't tell which one applies to me.**

The API you build on decides it. Task budgets belong to the Messages API, where you set `output_config.task_budget` with the beta header `task-budgets-2026-03-13` on a supported model. A task budget is an advisory token count for a full agentic loop, and the API does not stop Claude when it is reached.

Claude Managed Agents does not offer task budgets at all. To cap spend there, use session budgets. A Managed Agents budget amount is given in cents, so "500" means $5, whereas a task budget's `total` is a number of tokens. Task budgets are also unavailable in Claude Code and Cowork.